Naming a key, picking its scopes, and clicking **Create** are the core actions for issuing an Enterprise Admin API key, the credential that manages a Claude Enterprise organization. If `delete:compliance_user_data` was among your picks, finish with **Confirm and create key**. All of this starts from the **Create key** button after you sign in to claude.ai and go to **Organization settings** > **API** (https://claude.ai/admin-settings/api-access), in the section labeled **Keys**.